A support engineer at a manufacturer swapped a planner's old data folders back in after a Windows Office update. The skills returned, but many past conversations are still missing from the list. The company runs the assistant through its own cloud, and staff have no Claude account sign-in.

In a third-party platform deployment of Claude for M365 without a Claude account sign-in, restored conversations can stay unlisted because of the identity they were saved under.

* **Per-installation identifier.** The update gave the add-in a new local storage with a new identifier. Conversations saved under the old one stay on disk, but the add-in doesn't list them.
* **Entra ID sign-in.** If Office has not supplied the sign-in since the new local storage was created, the conversations appear once it does. An Office build without nested app authentication never supplies it.